Cost per run ranged from $0.49 USD to $1.40 in Anthropic's test of a bug-report triage agent on an earlier Claude model, while accuracy stayed between 78% and 85% with differences inside run-to-run noise. The $1.40 runs produced a six-section memo, the $0.57 runs used the original two lines, and the $0.49 runs returned one line. Model and tools were held constant over three runs per variant. What changed was the final-answer instruction, which set the requested answer format.